A port that ships bug-for-bug carries the original program's defects into the new language, so deferred work needs a record somewhere. In Anthropic's Claude Code Migration Kit, that record is three kinds of marker in the ported code:

```
BUG(port)
TODO(port)
PERF(port)
```

The assumption that the port shipped bug-for-bug, and that these markers cover everything it put off, is the starting point of the kit's post-parity burndown prompt, `prompts/06-post-parity.md`.